**Am I right that my key's access to review cases affects which review notices the Claude API will list for me?**

You are. The beta List Review Notices endpoint returns a notice only if the API key can read every case in that notice's `case_ids`. A key that can't read even one of those cases won't get the notice. The endpoint lists Anthropic's notices to the organizations that the API key can reach, newest first by default. Get Review Notice reads a single notice by its ID:

```
GET /v1/compliance/review/notices
GET /v1/compliance/review/notices/{notice_id}
```